A DevOps engineer hears that the link between Claude and the company's GHE instance has been misbehaving since Tuesday. She has three theories: an admin changed the setup, users disconnected, or webhooks are failing their signature check.

Each theory maps to activity types in the Claude Compliance API, read through `GET /v1/compliance/activities`. Admin actions on the setup are `ghe_configuration_created`, `ghe_configuration_updated` and `ghe_configuration_deleted`. A user connecting to a GHE instance is `ghe_user_connected`, and a user disconnecting from one is `ghe_user_disconnected`. A failed webhook signature validation is `ghe_webhook_signature_invalid`.

One request can test all three theories, because `activity_types[]` takes an array:

```http
GET /v1/compliance/activities?activity_types[]=ghe_configuration_updated&activity_types[]=ghe_user_disconnected&activity_types[]=ghe_webhook_signature_invalid
```

She should keep requesting pages until `has_more` is `false`.